A junior attorney, Farah, is asked how her company has handled limitation of liability in the past, and she suspects the answer is scattered across memos, old emails and signed agreements. The topic brief mode of the `/brief` skill, in the legal plugin of Anthropic's anthropics/knowledge-work-plugins repository, fits this kind of question:

```
/brief topic limitation of liability
```

The skill lays out three steps for Claude. It accepts the topic query. It then searches connected sources: documents for internal memos, prior analyses, playbooks and precedent; email for prior communications on the topic; chat for team discussions; and the CLM (contract lifecycle management system) for related contracts or clauses. Finally, it synthesizes the findings into a structured brief. The result reflects those connected sources and does not substitute for formal legal research.